# Team memo: two Claude Code workflows for our repository

We are adopting Claude Code dynamic workflows, which are JavaScript scripts that Claude writes to orchestrate many subagents. Anyone on a Pro plan needs to turn them on from the Dynamic workflows row in `/config`.

**Pull request review.** This workflow starts one reviewer for each changed file. All of their findings then go to a single agent, which ranks them and removes duplicates, so the author gets one summary. The prompt is:

```text
use a workflow to review every file changed in this PR for correctness issues, then merge the per-file findings into one ranked summary
```

**Flaky test hunt.** This workflow searches in rounds and finishes when further rounds add nothing to the list. The prompt sets the threshold at two consecutive empty rounds:

```text
use a workflow to find flaky tests in this repo: run the suite repeatedly, record which tests fail intermittently, and stop once two rounds in a row find nothing new
```

**Saving.** Run `/workflows`, select the run, and press `s`. Choose `.claude/workflows/` in the project so that everyone who clones the repository gets the command.

**Reading the saved file.** It opens with a `meta` block, followed by a body of plain JavaScript that uses top-level `await`. Three functions do the orchestration:

- `agent()` spawns a single subagent, such as the one that ranks review findings.
- `pipeline()` runs one subagent for each item in a list, such as a list of changed files.
- `parallel()` runs a set of agent tasks at the same time and waits until all of them finish.